**The Publishing setting in Claude**

Publishing is an org-level setting in Claude, located in Organization settings > Plugins & skills (Policy tab). It controls whether users can publish to the org library, and it takes one of three values:

- **"Off":** users cannot publish at all.
- **"Requires review":** each submission is published once it is approved by an owner or by anyone whose role has Libraries set to "Can manage".
- **"Open":** users publish freely.